The question you are asking decides which API to call for Claude Managed Agents (beta) usage. If it is "which account is this session usage reported under?", take the usage report of the legacy Usage and Cost API and group it by `service_account_id` or `account_id`. If it is "how much did this agent, or this one session, use?", group by `session_id` or `agent_id` in the Usage and Cost Analytics API.